The more that is at stake, the closer the look a delivered result deserves, and no result should be used unchecked. Cited links, files and queries let a reviewer retrace the route to the answer, which is why the request should ask for them. When something seems off, the checklist message that Claude updated while working reveals the steps it took. Together these make up the review step for work handed to Claude Tag.